**Tracing one tool round trip on Claude Opus 5.6**

A shipment-tracking assistant written with the Anthropic Python SDK answers one question in two Claude API requests. Both repeat the same `model`, `max_tokens`, `thinking` and `tools` values, which the code keeps in one dictionary.

```python
import anthropic

client = anthropic.Anthropic()

track_tool = {
    "name": "track_parcel",
    "description": "Get the delivery status of a parcel.",
    "input_schema": {
        "type": "object",
        "properties": {"parcel_id": {"type": "string", "description": "The parcel ID."}},
        "required": ["parcel_id"],
    },
}
settings = dict(
    model="claude-opus-5-6",
    max_tokens=16000,
    thinking={"type": "adaptive", "display": "summarized"},
    tools=[track_tool],
)
question = {"role": "user", "content": "Where is parcel K204?"}

response = client.messages.create(**settings, messages=[question])

tool_results = [
    {"type": "tool_result", "tool_use_id": block.id, "content": "Out for delivery"}
    for block in response.content
    if block.type == "tool_use"
]

continuation = client.messages.create(
    **settings,
    messages=[
        question,
        {"role": "assistant", "content": response.content},
        {"role": "user", "content": tool_results},
    ],
)

for block in continuation.content:
    if block.type == "text":
        print(block.text)
```

**Request one.** Claude Opus 5.6 calls the tool and might think first. Adaptive thinking lets it decide whether the request needs thinking, so a `thinking` block may or may not precede the `tool_use` block.

**Between requests.** The comprehension selects `tool_use` blocks by type and builds one `tool_result` for each, copying `block.id` into `tool_use_id`. The status string stands in for a real lookup.

**Request two.** The history holds three messages: the question, the assistant's content, and a `user` message whose `content` is the list of results. The API requires the last assistant message's `thinking` blocks during tool use, and passing `response.content` whole and unedited keeps them. The answer is printed from `text` blocks.

**If you later force the tool.** Adaptive thinking accepts forced tool use except on certain listed models, so confirm support first. Where it is accepted, the response opens with the tool call and has no `thinking` block. The code above never looks for one by position, so that shape is safe here.